A bakery owner would like a hand with supplier emails, but before linking her mailbox she wants to know when Claude would actually look at it and how she could back out. With Claude's Microsoft 365 connector, access happens on her request: Claude accesses Microsoft 365 when she asks, or when a scheduled task that she set up needs it. She can disconnect at any time to remove Claude's access. For a personal Microsoft account, available on Free, Pro, Max, and Ultra plans, she finds Microsoft 365 in her connected services and clicks "Disconnect." Claude then no longer reads or changes anything in that account. The permission she gave Claude stays active in her Microsoft account until she removes it there.